The marketing coordinator at a software startup must bring a proposal for Quora advertising to Friday's meeting. Nothing has been signed off, so he needs a plan on paper and does not want any campaign set up in the account yet. In the Claude marketplace, the Quora Ads Optimizer plugin by Automations.app offers `quora-ads-campaign-plan`, a skill that plans Quora Ads campaigns without creating anything. It covers four things: the campaign objectives, the ad-set structure, the budgets and the measurement. Those four can serve as the headings of his proposal. Because the skill stops at planning, he can use it before approval and leave the decision about building the campaigns to the people at the meeting.